**Talking instead of typing when Claude connects through a third-party platform**

Consider a user in Excel, PowerPoint, Word, or Outlook whose organization reaches Claude through Google Cloud Vertex AI, an LLM gateway, or a similar third-party platform. To use voice, this person relies on the dictation built into the operating system or on the Office application's own dictation feature. Either one replaces dictation in Claude for M365, which only organizations with direct Claude authentication receive.